**I opened the sample ad policy in the claude-cookbooks content moderation example expecting a config file of rules, but it's just paragraphs of English. Is that on purpose?**

Yes. The Northwind Media Network "Ad Creative Acceptance Policy" in Anthropic's claude-cookbooks repository is deliberately "written the way a policy team actually writes: prose, for humans." Producing enforceable rules is left to a compiler, whose job is to turn each numbered clause into one or more machine-checkable rules over the extraction schema, meaning the set of fields available for rules to check. A single clause may therefore become several rules: clause 1.1 on alcohol combines 21+ targeting, a responsible-drinking message, and a ban on depicting anyone who appears under 25. When a clause can't be reduced to the available fields, the compiler is supposed to say so explicitly.